**`@beta` and `@v1` in Claude Code Action workflows**

`anthropics/claude-code-action@v1` is the reference that the Claude Code Action migration guide uses for v1.0 in its examples, in place of `anthropics/claude-code-action@beta`, which its v0.x examples use. The `uses:` line changes between before and after, while the `anthropic_api_key` input stays exactly as it was.

```yaml
# v0.x
- uses: anthropics/claude-code-action@beta
  with:
    anthropic_api_key: ${{ secrets.ANTHROPIC_API_KEY }}

# v1.0
- uses: anthropics/claude-code-action@v1
  with:
    anthropic_api_key: ${{ secrets.ANTHROPIC_API_KEY }}
```